**We keep shared skills in a separate folder outside the project that our Claude Agent SDK agent works in. Is there any way for the agent to see them without copying files around?**

Yes. Pass that folder through the `additionalDirectories` or `add_dirs` option, and have the `"project"` source enabled in the setting sources option (`settingSources` in TypeScript, `setting_sources` in Python). With `"project"` active, the Claude Agent SDK also loads the `.claude/skills/`, `.claude/commands/`, and `.claude/agents/` folders of each directory you add, so your skills need to sit under `.claude/skills/` inside the shared folder. The SDK hands these directories to Claude Code as `--add-dir`.